A hobbyist has built a birdwatching log and exposes it to Claude through an MCP server, which receives Claude's tool calls. The server accepts connections from anywhere, with no firewall restriction or IP allowlist in front of it. After seeing that Anthropic publishes IP ranges, she wonders whether she has skipped a setup step.

She hasn't. Anthropic's outbound IP addresses are the fixed addresses from which Anthropic sends requests to your systems. You need to allow them only if your firewall or an IP allowlist restricts connections from Anthropic services, such as MCP connectors. When nothing restricts those connections, nothing needs to change.

The situation differs if she later moves the log behind a firewall that blocks unknown sources. At that point she would allow Anthropic's outbound IPv4 ranges, `160.79.104.0/21` and `153.61.208.0/20`, as incoming traffic to her server.